Running with no check, waiting for your client's sign-off, or letting the server judge each call: these are the three ways Claude Managed Agents can treat a tool call. They map, in that order, to the `permission_policy` types `always_allow`, `always_ask` and `auto`. Under the last one, the server's verdict is to run the call, deny it, or pause for approval. All tool kinds accept these policies: the prebuilt agent toolset, tools exposed by connected MCP servers, and custom tools. For a custom tool, enforcing the result falls to the application that runs it.